# How `ant apply` decides what counts as a resource

`ant apply` is the command in Anthropic's `ant` CLI that syncs Claude Managed Agents resources (agents, environments, skills, memory stores, vaults and deployments) from files in a repository. It needs `ant` 2.18.0 or later. It accepts individual files, a directory or `.`, and a directory is walked to any depth. During the walk, four kinds of match are applied:

1. Any file with a top-level `type:` key.
2. Any file directly inside `agents/`, `environments/`, `memory_stores/`, `vaults/` or `deployments/`.
3. Any file whose name is, or starts with, `agent`, `environment`, `memory_store` or `deployment`.
4. Any directory that holds a `SKILL.md`.

The filename rule depends on word order. The kind has to lead, so `agent.md` and `environment_staging.yaml` are recognized while `staging-environment.yaml` is not. Vaults are absent from the filename rule altogether: a vault file kept outside `vaults/` must contain `type: vault`.

These rules allow a second layout besides one folder per kind, in which each agent has its own directory:

```
agents/<agent-name>/agent.md
agents/<agent-name>/environment.yaml
agents/<agent-name>/vault.yaml              # contains type: vault
agents/<agent-name>/deployment-<name>.yaml
```

A file named for its kind alone, such as `agent.md`, takes the name of the directory it sits in.

The breadth of the matching is also its hazard, because other tools use the same names. Conda has `environment.yml`, Kubernetes projects have `deployments/`, and Claude Code plugins overlap as well. A cloned repository can hold such files that its user never read, and a walk would apply them. Listing the files you wrote avoids that, and `.` or a directory is best kept for when the whole tree is really wanted:

```sh
ant apply --dry-run -v agents/summarizer.md environments/cloud.yaml
```